**Worked example: why the session count differs from what a user remembers**

A researcher in a Claude Enterprise organization recalls four conversations. An analyst compares that account with `GET /v1/compliance/apps/sessions/local`, the Compliance API list of sessions run on users' machines.

*Conversation 1: Claude Code, finished before capture started for the organization.* It contributes zero records, because the list holds only sessions with at least one captured call. Had it still been running when capture began, it would be listed, with `created_at` set to its first captured call.

*Conversation 2: Claude Code, context cleared once.* It contributes two records. A local session corresponds to a single client session ID, and clearing context starts a new record just as opening a new conversation does.

*Conversation 3: Claude Science desktop app.* It can contribute several. The list may include separate sessions for the app's background work, such as naming the conversation. Newer app versions add the reviewer and delegation tracks to that work, while older versions place some of it as extra messages in the conversation's own transcript. A conversation continued across some app updates shows up as two sessions. All of this is expected.

*Conversation 4: the Claude add-in for Google Docs, deleted afterward.* It contributes one record. Deletion in the Google Docs, Sheets, and Slides add-ins and in Claude for Microsoft 365 is client-only. No `deleted_at` field exists, and only retention removes the session from the list.

Two cautions apply when matching these records. The `id` values are opaque, with a format that might change without notice, so they should not be parsed for links between records. A listed session can also contain messages marked unavailable, for example when Anthropic's data-handling policies withhold their content.